**About ±14 points from 25 cases run twice**

Running a Claude-powered application on 25 eval cases, two times each, yields a pass-rate that is uncertain by roughly ±14 points. The figure comes from multiplying cases by repetitions to get 50, taking the square root, and inverting it. Written generally, that is `1/sqrt(n·reps)`, with `n` for cases and `reps` for repetitions per case. This estimate is the eval's noise floor, and raising either factor lowers it.